`googlecloud.ClientConfig` is the value passed as `cfg` to `googlecloud.NewClient(ctx, cfg)` in the Anthropic Go SDK. It configures the client for Claude Models on Google Cloud (Anthropic managed), which is in beta. Its `WorkspaceID` field names the workspace. The `ANTHROPIC_GOOGLE_CLOUD_WORKSPACE_ID` environment variable is the other way to provide that ID.

```go
import "github.com/anthropics/anthropic-sdk-go/v2/googlecloud"
```